A quoting coordinator named an earlier part as the starting point for a line, but when a colleague opened that model it had unsaved changes in it. He wants to know whether the quote is now stuck.

It is not. In the rfq-to-quote skill of the Claude for Manufacturing plugin, Path B adapts a different part's model, and when that cannot work the line falls back to C2, where the estimating model is built from the customer's drawing. The fallback applies when the prior model is not on file, is not found, cannot be opened by the user, or has unsaved changes. It also applies when the drawing calls for a change that none of the model's driving parameters controls, when regeneration fails, or when the read-back does not match the drawing. The line is then reported as C2 with the reason, never as Path B.